**Q: Why does the Brand Voice plugin bother searching Box? Isn't it just file storage with little brand value?**

Box is cloud file storage, but the plugin's search strategies rate it highly. According to Tribe AI's discover-brand reference, official brand documents, shared decks and style guides frequently live in Box, and it often holds the "source of truth" brand guides as PDFs or Word documents. The skill searches for folders named "Brand Guidelines", "Marketing Assets", "Brand Kit", "Style Guide" and "Sales Collateral". For individual documents it uses queries such as "brand guide", "messaging document" and "brand standards", plus "style guide", with the two guide queries aimed at PDF and Word files.